**Design rules for the Claude button**

Claude buttons are the controls that an app shows for signing in with Claude and for Linked billing, both part of Claude Platform OAuth. They share one design, and an app may alter it in exactly two ways: by changing the size, and by choosing the light or the dark button. The font, the colors, and the size of the logo compared with the words stay as Anthropic specifies them. Claude Platform OAuth is a Beta Service, so its endpoints, parameters and behavior can change, and it might not be suitable for production use.